# Private Equity, Private Credit, and Venture and Growth Compared

Three of the strategies in Anthropic's guide "The AI Investment Firm" are private equity, private credit, and venture and growth. For each, the guide names where to start with Claude and which processes are distinctive.

| Strategy | Recommended starting points | Distinctive processes |
|---|---|---|
| Private equity | Data-room reading, the deal model, the investment-committee memo | Portfolio monitoring across companies; bringing the firm's playbook into the portfolio companies |
| Private credit | Financial spreading, the credit model, the credit memo | Covenant and borrower monitoring across the book; each amendment and waiver request read against the original terms |
| Venture and growth | Sourcing, founder and market diligence, portfolio KPI roll-ups | Turning sparse, messy company data into a comparable view |

A data room is the collection of documents shared for diligence on a deal. Financial spreading means entering a borrower's financial statements into a standard format, and a covenant is a condition in a loan agreement. KPI stands for key performance indicator.

Private equity and private credit have parallel starting lists. Each includes a model and a memo: the deal model and investment-committee memo on the equity side, the credit model and credit memo on the lending side. Both also have monitoring among their distinctive processes, though the object differs. Private equity monitors across portfolio companies, while private credit monitors covenants and borrowers across the book.

The venture and growth list names neither a model nor a memo. It begins with sourcing and with diligence on founders and markets, and its distinctive process addresses data quality, since the company data is described as sparse and messy.